**Decision Guide: Someone Wants an Agent Approved**

This guide follows the reasoning of Jason Clinton, Anthropic's Deputy CISO, for security leaders who must rule on an agentic AI request.

**If you are inclined to refuse outright:** Clinton expects the refusal to produce shadow adoption. Shadow adoption has zero telemetry and generally no off switch.

**If you are inclined to approve without controls:** he expects incidents, and he warns that the first serious agent incident at a company will set its AI program back.

**If you are waiting for zero risk:** Clinton says that is not the CISO's responsibility in the age of agentic AI. The job is to make agentic risk legible and bounded. Security leaders can then deliberately accept what they can manage, and the business moves on their terms instead of around them.

Anthropic's own review opens by asking what untrusted content the agent ingests. Untrusted content is anything an attacker could plausibly write or alter, such as outside email, the open web, third-party documents or public repositories.

**If the agent ingests no untrusted content:** Clinton puts the agent-specific risk near zero and advises moving quickly.

**If the agent does touch untrusted content:** it could be exposed to prompt injection, depending on how robust the model's defenses are. In a prompt injection, an attacker hides instructions inside material the agent reads, and the agent obeys the attacker instead of the user. Clinton says models are getting meaningfully better at resisting these attacks and that success rates keep falling, though they have not reached zero. Anthropic's remaining review questions cover the agent's actions, its blast radius and its observability.